# Troubleshooting missing or stale messages in the TypeScript Agent SDK

## The output of `/usage` or `/context` never appears

**Cause:** The application waits for `SDKLocalCommandOutputMessage`, the system message with `subtype: "local_command_output"`. Claude Code doesn't emit that type.

**Fix:** After sending a command such as `/usage` or `/context` as a prompt, take its output from the `SDKAssistantMessage` that arrives.

## Some turns have no prompt suggestion

**Cause:** `SDKPromptSuggestionMessage` (`type: "prompt_suggestion"`) holds the predicted next user prompt in its `suggestion` string. It follows a turn only if two conditions hold: `promptSuggestions` is enabled, and Claude Code generated a suggestion for that turn.

**Fix:** Enable `promptSuggestions` if no suggestions ever arrive. If they arrive only sometimes, treat the gaps as normal, since Claude Code skips suggestions for some turns.

## `supportedCommands()` keeps returning the startup list

**Cause:** In Agent SDK versions before v0.3.216, the method returns the snapshot captured at initialization, and later changes never reach it.

**Fix:** Move to v0.3.216 or later. There the method follows the latest push, so after an `SDKCommandsChangedMessage`, the message announcing that the available commands changed mid-session, it returns the same updated list that the message carried.

## Narrowing on `"conversation_reset"` fails to compile

```typescript
if (message.type === "conversation_reset") {
  console.log(message.new_conversation_id);
}
```

**Cause:** `SDKConversationResetMessage` signals that a session's conversation was replaced. Before Claude Code v2.1.203, the `SDKMessage` type mentioned it although the published typings never declared it. With `skipLibCheck` disabled, the check above failed to typecheck.

**Fix:** Use an SDK release bundling Claude Code v2.1.203 or later, where the type is declared. The SDK's patch number tracks the bundled Claude Code version.